**Quick one: which `sessions.create` field decides the path where a Managed Agents session sees my input file?**

It's `mount_path`, set on an entry in the `resources` array. In the TypeScript SDK, each file entry has `type: "file"`, the `file_id` returned by `client.beta.files.upload`, and the path to mount it at. `resources` is passed next to `agent` and `environment_id`, and this example also enables `async_tools`:

```typescript
const session = await client.beta.sessions.create({
  agent: { type: "agent", id: agent.id, version: agent.version },
  environment_id: environment.id,
  async_tools: { type: "enabled" },
  resources: [{ type: "file", file_id: file.id, mount_path: "/data.csv" }],
});
```

Here `file` is the upload result, while `agent` and `environment` were created earlier, since a session needs an agent that already exists. The uploaded file is mounted at `/data.csv` for this session.